**Q: The bundle our authorization server used to be in isn't offered when I reconnect it in Claude Tag. Can't I just drop it into one of our other existing bundles?**

Create a bundle for that server alone instead. This applies both when the **Access bundle** list omits the original bundle and when the dialog shows no list. An existing bundle causes two problems: the connection would reach every place where that bundle already applies, and any place you add to it would receive everything else the bundle contains. A new bundle applies nowhere at first, so after connecting, choose where it applies and add only the places where the connection applied before. You can note those from the connector's **Access from** table before removing the server.